On an Enterprise plan, a first attempt to publish a design system artifact with `/design-sync` in Claude Code can fail because the organization setting it depends on starts out off. Team plans need the same setting enabled. Ask an Owner to turn it on at claude.ai under **Organization settings > Artifacts**, and, where custom roles are in use, to grant the matching capability. Both the setting and the capability are named **Design systems**.